Exchange-based flows, in which a stored secret is traded for a session token, need special handling with Claude Managed Agents (beta) vaults. An OAuth client-credentials grant is one such flow. An `environment_variable` credential replaces its placeholder with the secret on outbound requests only and does nothing to responses. If a client in the sandbox performs the exchange, the token that comes back is unredacted there. Run the exchange yourself, and put the resulting token in the vault in place of the original secret.